Most applications built on Claude resend the same system prompt and tool schemas from one request to the next. With a high number of similar requests, reusing the work done on that content brings significant gains in speed and cost, which pay off as the application scales. For that reason the Claude Academy course on Google Cloud's Vertex AI recommends adding prompt caching early in the development process and making it a default part of the chat functions that call Claude.